**Q: What happens when a Claude Code session gets close to full? It said "Compacting conversation..." and I hadn't asked for anything.**

That message is automatic compaction. Claude Code's context window, the space Claude has for working memory, is finite. When a session approaches the limit, Claude Code compacts the context on its own. Compaction frees space in two ways: it summarizes the important details of the conversation, and it removes tool call results that are unnecessary.

The caveat is that compaction can lose details, so something from earlier in the session might not survive into the summary. You can also trigger compaction yourself with the `/compact` command instead of waiting for the session to near the limit.